Update Bundle sets the instructions of a Claude Tag Bundle. The Anthropic TypeScript SDK added it in version 1.9.0, released on 2026-11-16, and in that release Bundle began returning `instructions`. Version 1.9.0 also changed the read endpoints for RBAC (role-based access control) Roles, adding source and error codes to them.